Deleting a BigQuery dataset, table, routine or model cannot be undone, and neither can a write made with `WRITE_TRUNCATE`. To guard against hitting the wrong object, Claude is directed to check the fully-qualified target before sending such a request, preferably after trying a `dryRun` or a `SELECT`. This guidance on `DELETE` calls and truncating writes comes from the REST endpoint reference of the bigquery-api skill, which ships in the bigquery plugin of anthropics/claude-tag-plugins.